**Giving an organization a fallback Project for Claude Code usage reports**

An administrator may want Claude Code usage to land under a chosen claude.ai Project whenever no earlier source, such as an environment variable or settings file, supplies a valid one. Nothing is set out of the box. From v2.1.305, the fallback goes in `managed-settings.json` as a Project UUID or ID string in the single `default` field of `attributionProjectPolicy`:

```json
{"attributionProjectPolicy": {"default": "0189c4f2-7d3a-7b1e-9c5d-2f6a8b0e1d34"}}
```

The conditions that govern sending `attributionProject`, including claude.ai sign-in and direct Anthropic API use, apply to it too.